**When adding `CLAUDE.md` displaces existing instructions**

A repository may already carry agent instructions that Claude Code has been reading, and those instructions can drop out once someone creates a `CLAUDE.md`. Adding the personal preferences file `CLAUDE.local.md` has the same effect. Keeping both sets of instructions in play takes an import of the older file into the newly added one. The older file is `AGENTS.md`, which Claude reads on its own only while neither `CLAUDE.md` nor `CLAUDE.local.md` has been added.